**`IS_DEMO` in Claude Code**

`IS_DEMO` is the Claude Code environment variable for demo mode, turned on with the value `1`. Demo mode does two things. It hides the user's email and organization name from both the header and the output of the `/status` command, and it skips onboarding. The mode is useful when a session is being streamed or recorded.

```bash
export IS_DEMO=1
claude
```